**I removed the terminal from the desktop image. Are the run dialog and app launcher harmless, or am I missing something?**

They carry the same risk as the terminal. With the beta computer toolset in the Claude Python and TypeScript SDKs, once a terminal, run dialog, or launcher has keyboard focus, the `type`, `key`, and `hold_key` tools run whatever Claude types there. A click can also start a program. Remove all three kinds unless the task depends on one.

When the task does depend on one, add two protections. Have your `confirm` approval callable ask a person before keyboard input and before clicks, and isolate the desktop so that a command can reach no further than the task needs.